**Why does a plugin eval care about my git version? It printed "git 2.30 is too old for claude plugin eval" and ran nothing.**

The `git` on your `PATH` is older than 2.31, so `claude plugin eval` stopped before running any case and exited 1. Install git 2.31 or later and rerun the suite.

For each run, Claude Code switches off git hooks, credential helpers and other programs that a repository's git configuration can start. It does this through environment configuration (`GIT_CONFIG_COUNT`), which git reads only from version 2.31. An older git ignores it, so the suite stops rather than scoring runs in which those programs could execute.

This check arrived in Claude Code v2.1.283. It applies only when git is installed, and without git the command runs normally.